Decoding the token her Cloud Functions code just fetched, a developer at a car-rental firm finds no service account address in it. The function classifies damage reports with the Claude API, and her Anthropic federation rule, the object that matches token claims, checks that address.

The request was missing `format=full`. In Workload Identity Federation (WIF) with Google Cloud, the workload asks the metadata server for an identity token and exchanges it for a short-lived Claude API access token. Including `format=full` makes the token carry the `email` claim. The complete request is:

```text
GET http://metadata.google.internal/computeMetadata/v1/instance/service-accounts/default/identity?audience=https://api.anthropic.com&format=full
Metadata-Flavor: Google
```

Two other parts deserve a check. The `Metadata-Flavor: Google` header goes with the request, and the `audience` value should be the one registered on the Anthropic side, here `https://api.anthropic.com`.